Suppose the Claude API sent your MCP server an `initialize`, then a `tools/list`, then a `tools/call`. After December 15, 2026, API tracing recorded each of the three separately, since every request or notification got a span of its own. That held on the Messages API and in Managed Agents sessions alike. The record was called an MCP client span, and the `traceparent` delivered to your server referenced it.